"So nothing at all is stored?" asks a new hire on a moving company's quote bot, after hearing that the schema enforcement on its `estimate_move` function counts as eligible for zero data retention.

The answer has conditions. Strict tool use, the `strict: true` setting that makes Claude's tool inputs follow a JSON Schema, has qualified eligibility for zero data retention on Claude Platform. Prompts and Claude's outputs are not stored, so a customer's description of a three-bedroom move and the reply to it fall under that term. The JSON schema is the exception: it is cached for up to 24 hours since last use. Restrictions also apply to Covered Models, so the team should check whether the model that the bot calls is one of them before repeating the claim in full.